Marta, a freelance translator, wants to hand Claude whole tasks on her computer instead of going back and forth in chat. She works on a Windows desktop at home and carries a Linux laptop when she travels, and she isn't sure which plan or app she needs.

The product for her is Claude Cowork, and it requires a paid plan: Pro, Max, Ultra, Team, or Enterprise. Every one of those plans can use Cowork in Claude Desktop, the desktop app for macOS, Windows, and Linux (beta). Once Marta is on any paid plan, she goes to claude.com/download to get the app. If she already has Claude Desktop installed, the same address is where she updates it. Her choice among the paid plans doesn't affect whether Cowork is offered in the desktop app.